The desktop extension allowlist in Claude Desktop (Team and Enterprise plans) turns off installed extensions that aren't on it, and it can turn them back on. After an Owner adds the extension to the allowlist, it comes back on the next time the Claude desktop app checks the allowlist, and the user doesn't need to reinstall it. Only extensions installed from the in-app registry turn back on this way. One that was installed from a file stays off.